Claude Code, Anthropic's coding product, does three things when given a task, according to its product page: it builds the plan, it asks clarifying questions, and it handles work that runs for hours or days. Anthropic's examples of what Claude Code can take on include explaining an unfamiliar codebase, turning issues into pull requests, and running multi-hour refactors and migrations.